Key creation on Claude Platform can be switched off at two levels, and an organization admin does it in the Claude Console at `platform.claude.com/settings/security`, the Security page. To affect just the keys scoped to the default workspace, the admin changes **Allow creating new API keys in default workspace**. To halt the creation of new API keys across the entire organization, the setting to turn off is **Allow creating new API keys**.